**Worked Example: A Team Meeting Recorded Through the MeisterTask MCP Server**

Suppose a team lead keeps her team's work in MeisterTask, a work management platform, and wants her AI assistant to write up a planning meeting. The link between the two is the MeisterTask MCP server, which joins her MeisterTask workspace to the assistant. She authorizes it first, since the assistant's ability to work in the workspace depends on that step.

After the meeting she gives the assistant her rough notes. According to MeisterTask's listing in the Claude marketplace, an authorized assistant can capture meeting notes as MeisterTask Notes and automatically turn the action items into assigned tasks. A line such as "Priya drafts the agenda" would thus become a task assigned to Priya. Among the server's note tools is `mt_notes_create`, and for finding and reading notes it lists `mt_notes_get`, `mt_notes_batch_get`, `mt_notes_list`, `mt_notes_children_list`, `mt_notes_favorites_list`, and `mt_notes_groups_list`. Removing a note corresponds to `mt_notes_delete`.

A week later the plan changes. The listing says that the assistant can read and edit Notes so that team documentation stays current as work progresses, so she asks it to revise the write-up.

A colleague then questions one decision. The server covers conversation around a note with six tools. Discussions are handled by `mt_notes_discussions_create`, `mt_notes_discussions_list`, and `mt_notes_discussions_resolve`, while comments are handled by `mt_notes_comments_create`, `mt_notes_comments_update`, and `mt_notes_comments_delete`.